**Q: My self-hosted Claude Code runner quits every time it finishes its work. Is something misconfigured?**

No, that is the default. In Claude Code self-hosted environments (public beta on Team and Enterprise plans, off by default), the runner flag `--drain-grace-sec` defaults to `0`, so the runner exits as soon as its active sessions finish, without polling for more. A runner locks to the owner of its first session, and exiting lets an orchestrator such as Kubernetes restart it with a fresh disk, ready for any owner. This isolates each owner's checked-out code without the runner having to delete disk state between owners.

Set a positive value to keep it around longer. It then polls the locked owner's queue for that many seconds before exiting.